**`policy_mode: layered` in the Claude apps gateway**

`policy_mode: layered` is a setting of the Claude apps gateway whose handling of managed MCP servers changed in Claude Code 2.1.321.

```
policy_mode: layered
```

Managed MCP servers now add up over every matching policy, and a policy with `match: {}` is included in the total. Operators should note the effect on existing deployments: a gateway already on this mode serves more after the upgrade.